**Q: My agent uses text editor and bash and works well. Will adding the memory tool change how those two behave?**

It won't. On Claude Platform the memory tool is orthogonal to your other tools, so the text editor and bash keep working as they did before. What memory contributes is a place for Claude to write down facts and retrieve them later. Without it, those facts would be lost when the context window resets. For a coding agent, that could be a project decision made in an earlier session that still matters in the current one. To add it, append `{ "type": "memory_20250818", "name": "memory" }` to the existing `tools` array of your Claude API request.